At the end of a pilot project, a site reliability engineer named Fatima tries to tear down everything her Terraform configuration built. The destroy stops with an error at the bucket registered with Anthropic, and the item is still listed in her state.

This is the expected behavior of `anthropic_beta_external_storage` in the Anthropic Terraform provider, which is in public beta. The resource represents External Storage, a bucket in the organization's own cloud account that Anthropic writes inference data to. The Anthropic API refuses to delete storage that is in use. A destroy then fails with the API's message, and Terraform keeps the storage in its state. The same applies to any change that replaces the storage, such as editing `provider_config`, since a replacement destroys and re-creates the resource. Fatima should read the API's message in the failed run, knowing that Terraform still tracks the storage.